A property-management company's maintenance-ticket MCP servers sit behind an MCP tunnel in Claude Enterprise. Two minutes after an Owner revokes a connect token that someone copied, a manager asks the engineer whether the thief could still be intercepting tool requests and seeing what they contain.

The answer has two parts. Until the revoked token's open connections end, its holder can still take requests meant for your MCP servers, and those requests can fail. With only the token, however, the holder can't read them. The window closes within about 5 minutes, or within 1 hour during an outage of Anthropic's token check, and the revoked token can't open new connections meanwhile.

That reassurance about reading depends on the token being all that leaked. If stored keys, a host, or an Owner's account could also be exposed, check whether the compromised MCP tunnel response applies.